**Fixed the reported problem, and the upload failed again**

*Second attempt, new complaint. Why didn't the first response tell me everything? And what should my error handler switch on?*

When the Claude Enterprise Plugins API refuses an upload for breaking an upload requirement, the `message` says what is wrong but might not list every problem. Several rounds of fixes are therefore possible. That refusal is normally a `400` with no `error_code`, so log the `message` for a person to read. No plugin or version is stored.

Handle oversized requests separately: a body above 200 MB returns `413` with the error type `request_too_large`.

A local linter cannot promise success either. The server makes further checks, so an upload that follows every documented rule can still be refused.